An established organization that Anthropic can verify from public records should allow several weeks for review when it seeks the beta Enterprise Frontier Safeguards program. If it uses Claude Platform, Claude Platform on AWS, or Claude Models on Google Cloud (Anthropic managed), the place to submit the application is Anthropic's site for program applications, called the Verification Portal.